During a design review, a product manager named Hugo proposes a shortcut. He wants the language model's replies to follow a fixed format, and he has noticed a field with "structured" in its name in the team's tool server, so he suggests turning that on.

The field he saw is `structuredContent` from the Model Context Protocol (MCP) specification 2026-07-28, and it serves a different purpose. It holds result data that the server produces when a tool runs, such as a weather reading or a list of users, and sends back in the tool result. It is unrelated to LLM "structured outputs," meaning schema-constrained model generation. Filling `structuredContent` shapes what the tool returns to the client; it is not a way to constrain what the model itself generates, which is the goal Hugo had in mind.